**Our team has a Claude Console organization. Since the Claude Tag API is an API, I figured we could use it from there. Can we?**

Not as of its launch. When Anthropic announced the Claude Tag API on October 23, 2026, it said the API wasn't currently available to Claude Console organizations. The beta was offered to Claude Enterprise, where the organization's Primary Owner creates the Admin API key in claude.ai. The API, which reads and changes Claude Tag settings on Slack channels and workspaces, was therefore tied to the Enterprise account type at announcement, and a Claude Console organization could not use those endpoints at that time.